**Finding web tool settings in the Console**

To cap how much content `web_fetch` includes or to localize `web_search` results for a Claude Managed Agents agent in the Claude Console, open the Raw view of its configuration and set `max_content_tokens` or `user_location`. Limiting which sites the tools reach happens in a different spot: on the agent form, each of the two tools has a row for allowed or blocked domains in the Built-in tools card. The API for Managed Agents uses the beta header `managed-agents-2026-04-01`.